While configuring a Zoom sign-in for a recruiting app, a junior developer stores one OAuth address in a settings file and wonders whether it covers the whole flow. It does not. The zoom-oauth skill in the partner-built Zoom plugin (anthropics/knowledge-work-plugins) notes that Zoom's authorization code flow, used by apps acting on behalf of users, relies on two different endpoints.

User consent happens at `https://zoom.us/oauth/authorize`. The app redirects the person there to sign in and grant permission, and Zoom returns an authorization code. Token exchange happens at `https://zoom.us/oauth/token`, where the app posts that code and receives tokens.

The skill words it this way: "Use `https://zoom.us/oauth/authorize` for consent, but `https://zoom.us/oauth/token` for token exchange." The developer's settings file therefore needs two entries, one for each endpoint.